**The Claude model we picked refuses every attempt to disable thinking. Are we stuck with the full amount?**

No. On a model that always thinks, such as Claude Sonnet 5.6, you can still cut thinking down. Leave the `thinking` parameter out of your Claude API request and lower `output_config.effort`, with `low` as the value that minimizes thinking:

```json
{
  "output_config": {"effort": "low"}
}
```

This reduces thinking without removing it. When you need thinking fully off, the answer is a different model, one that can turn off thinking. Claude Opus 5 and Claude Haiku 5.5 do it with `"disabled"`, and Claude Sonnet 5.5 does it with `"between_tools"`, each at `high` effort or lower.